Building frontier agents in plain English and TypeScript is the purpose that Vercel's Claude Marketplace listing gives for an open source framework called eve. Someone who wants to begin building these agents with Claude starts from one command:

```
npx skills add vercel/eve
```

Once the eve agents are built, Vercel can take them to production in seconds, according to the same listing.